Whether the server remembers a turn is uncertain when Claude's output never conforms to the schema set for it. With message threads, the beta (header `message-threads-2026-08-12`) in which the Messages API holds a conversation between requests, the API might leave that response unsaved, while the SDK's thread helper can retain it. An application recognizes the situation in one of two ways: a stream delivers an `error` event, or the response has the stop reason `schema_enforcement_failed`.